**A Word file shows up as text/plain**

*I'm confused. A colleague added a Word file to our claude.ai project, but the Compliance API for our Claude Enterprise organization lists it with `mime_type` set to `text/plain`. Surely a Word upload should be a binary file?*

Not when claude.ai converts it. Documents that claude.ai turns into text as they are added to a project, Word files being one example, are listed as attachments of type `project_doc`. That type is a plain-text document, and its MIME type is always `text/plain`. The ID starts with `claude_proj_doc_`, as in `claude_proj_doc_01YnT8sBcWvUtXzQpMkRfDgH`. To read it, call Get project document content. Download file content is the endpoint for the other attachment type, `project_file`.